Paying double per token can add only about 7% to the cost of a solved task, because a stronger model may need less work to finish. Anthropic measured this on its SWE-bench Pro subset: $0.12 versus $0.11 per solved task, with solve rates of 87.4% versus 87.6%. The first figure in each pair is Claude Opus 5.5 at `low` effort, and the second is Claude Sonnet 5.5 at `high`, its default. Every Opus 5.5 token price, including cache reads, is twice Sonnet 5.5's.